**Decision guide: choosing a Zoom Tasks API operation**

This guide matches common goals to Zoom Tasks API calls, following the inventory in the partner-built Zoom plugin in Anthropic's knowledge-work-plugins repository. Operation IDs appear in parentheses.

**Is there no particular task yet?** Use the collection path. `GET /tasks/items` returns a list of tasks (`getMyTasks`), and `POST /tasks/items` makes a new one (`createTask`).

**Is the goal about one existing task?** Use `/tasks/items/{taskId}` and pick the method by intent:

- To see its details, send GET (`getTaskDetail`).
- To change its fields, send PATCH (`updateTask`).
- To delete it, send DELETE (`deleteTask`).

**Is the goal about a task's collaborators?** Extend the path:

- `GET /tasks/items/{taskId}/collaborators` shows who they are (`Getcollaboratorsofatask`).
- `POST /tasks/items/{taskId}/collaborators` adds collaborators (`addTasksCollaborators`).
- `DELETE /tasks/items/{taskId}/collaborators/{userId}` removes one (`removeTaskCollaborator`).

**Is the goal to edit an assignee, collaborator or comment in place?** The inventory lists no such operation. Those three resources live under `/tasks/items/{taskId}` and offer GET, POST and DELETE only. `PATCH /tasks/items/{taskId}`, which targets the task, is the only update in the list.

**Has an operation been chosen?** One check remains before implementation. According to the plugin's reference, Zoom sets scope names for each operation separately, and those names are often granular. The exact scopes should be read from that operation's page on the Zoom API Hub, rather than assumed from a neighbouring call on the same path.